**My background agent on Claude Fable 5.1 sometimes stops with "Next, I'll …" and then does nothing. Is my integration broken?**

Probably not. This is a known behavior of Claude Fable 5.1 when the prompt doesn't push it to finish. It sometimes announces its next step and ends the turn without taking it. A related pattern is asking permission, as in "Shall I apply this?", for a step that your original request had already covered.

Either way, the work waits until a person types "continue" or "go ahead." That rhythm suits pair programming and similar human-in-the-loop work. For an unattended agent, it leaves the model's long-horizon capability partly unused. System prompt instructions to carry out stated steps and to skip asking about already requested work reduce the problem.